**`application/vnd.amazon.eventstream` for Bedrock streaming in Claude Code**

`application/vnd.amazon.eventstream` is the content type Claude Code expects on a Bedrock streaming response. A response with any other content type triggers this message, which is classed as a network error:

```
Bedrock streaming response has content-type "..."; expected "application/vnd.amazon.eventstream"
```

The first quoted value stands for the content type the response had.